**Is `github.com/anthropics/anthropic-cli/v2` a different project from the `ant` CLI I already use?** The extra segment made me suspect a fork or a typo.

**Answer:** It's the same Anthropic CLI, at version 2.0.0. The suffix comes from a Go rule: once a module reaches major version 2 or later, its path has to end in that version. When `ant` moved to 2.0.0, the first release to use Claude API version `2026-10-21`, its module path gained `/v2` to comply.

The change matters if you install with Go:

```bash
go install 'github.com/anthropics/anthropic-cli/v2/cmd/ant@latest'
```

Leave `/v2` out and the command silently keeps installing the latest v1 release. The Homebrew command and the release downloads haven't changed.